# Walkthrough: moving an existing agent to Claude Opus 5.6 without losing its effort level

Suppose an agent in Claude Managed Agents (beta, header `managed-agents-2026-04-01`) runs on another Claude model with a stored effort level of `high`. You want it on `claude-opus-5-6` at that same level, and you are making the edit by hand with the Python SDK.

**Step 1: see what a bare switch would do.** An update that supplies `model` replaces the stored object. `effort` gets special treatment only while the model `id` stays the same, in which case an omitted `effort` keeps its stored level. This update changes the `id`, so omitting `effort` would reset it to the new model's default.

**Step 2: use the object form.** A model ID string has no room for settings. `effort`, `speed` and `inference_geo` each go next to `id` in an object. For `effort`, write `low`, `medium`, `high`, `xhigh` or `max`, or an object like `{"type": "high"}`. Restate any `speed` or `inference_geo` value that should remain.

**Step 3: make the update conditional.** Here `agent` is the copy you read most recently and `client` is a configured client.

```python
updated_agent = client.beta.agents.update(
    agent.id,
    version=agent.version,
    model={"id": "claude-opus-5-6", "effort": "high"},
)

print(f"New version: {updated_agent.version}")
```

Passing `version` is the recommended default for interactive callers. The value is 1 or higher, and the change lands only if the agent is still at that version.

**Step 4: handle a conflict.** A 409 means the agent has moved on since your read. It is returned even if your fields equal what is stored. Reread the agent and retry with the current version.

Amazon Bedrock handles some agent behavior differently.